An escape-room booking platform's developer logged in as an admin while attached to a workspace named Staging. He expected to see only Staging, yet he can manage every workspace. The single thing he can't touch is the organization's outgoing event callbacks.

Both observations match how an `org:admin` OAuth token behaves on Anthropic's Admin API. Being bound to a workspace doesn't confine the token to that workspace on these endpoints. The binding matters in one place: a token bound to any workspace other than the Default Workspace cannot use the organization webhooks endpoints, `/v1/organizations/webhooks`.

Three credentials do work there:

- an Admin API key (`sk-ant-admin...`);
- an `org:admin` token bound to the Default Workspace;
- an `org:admin` token bound to no workspace, obtained by logging in with the `ant` CLI under a new profile with `--scope "org:admin"`, no other scope, and `--base-url https://api.anthropic.com`.